**Q: Where does claude-for-manufacturing record that a row failed a data sanity check, and which checks can show up?**

It uses the `integrity_flags` column, which appears on every entity tab of the consolidated dataset that the `data-consolidate` skill emits. The column holds a list of named failures of the integrity checks defined in that skill's reference file `join-keys.md`. The contract lists eight names:

```
sign_convention
mixed_sign
end_before_start
duration_mismatch
ncr_part_differs
ncr_dated_before_wo
future_timestamp
units_conflict
```

When a row has failed none of them, `integrity_flags` is null. The column is separate from `mismatch_class`, which records how a row failed to join.